**Boundaries in Claude Code's auto mode, as of version 2.1.257**

Claude Code is Anthropic's agentic coding tool for the terminal and IDE. Its auto mode is a permission mode in which actions can be approved without a prompt to the user. Version 2.1.257 narrowed what passes that way and tightened how a session reaches beyond its working directories.

The first boundary concerns the environment around the session. Version 2.1.257 gave auto mode a rule named Containment Escape. It covers three kinds of action: fetches of cloud metadata credentials, egress evasion and cross-tenant reach. None of these is auto-approved any longer unless the environment marks it as expected.

The second boundary is the file system. Before the first file read outside the working directories, auto mode now shows a prompt, and it shows it one time. The user has the option to block such reads, and the setting behind that option is `permissions.blockReadsOutsideWorkingDirectories`.

Adding directories is limited as well. The `--add-dir` flag, the `/add-dir` command and the `additionalDirectories` setting all refuse network paths, meaning UNC shares and `/net/<host>` automounts. The refusal comes with a message and happens before Claude Code touches the path. Windows users use a mapped drive letter instead.

The last boundary is ownership. In Cowork and in claude.ai cloud sessions, reading an artifact that is not the user's own always asks the user first. Auto mode does not remove that question.